**Q: I assumed the 401 and 403 responses from my Python MCP server tell the client which scope to ask for. But one client gets a 403, re-authorizes, and still lacks the scope. Why?**

The assumption doesn't hold for the Model Context Protocol (MCP) Python SDK, which leaves `scope` out of its authorization challenges. The effect depends on the status code.

Following a `401`, clients find the scopes elsewhere: in `scopes_supported`, a field of the server's Protected Resource Metadata document.

The `403` case, sent when a token lacks one of the `required_scopes` in `AuthSettings`, is less dependable. Some clients respond by requesting only the scopes they already have, so step-up authorization might not get the missing scope. That fits the behavior you describe.